A legal-research tool's token report shows most of the spend going to helper agents, even for questions about a single case. The developer's first instinct is to rewrite the tool that Claude Fable 5.2 calls to start these subagents.

There is an earlier step. If the system prompt, skills or agent files contain lines telling the model to delegate, review those first.

After that, change the subagent tool's description only if Claude Fable 5.2 is starting more subagents than the tasks need. A new description helps most when the harness already invites delegation and subagents take a large share of token use, as in this product. A different setup, with a plain tool description and no other prompt text asking for delegation, likely needs no rewrite.

Roll out a changed tool description in new conversations only, since resuming a stored conversation after changing `tools` can fail with a 400 error.